**Q: what actually stops Claude Tag from eating our entire balance?**

The spend limit does. Claude Tag, the Team and Enterprise product that puts Claude in Slack, bills channel, thread, and group DM work against a usage balance, which is an amount of money an Owner funds. The spend limit is a cap on how much of that balance Claude Tag may consume in each billing period, and an Owner sets it. It doesn't govern one-to-one DMs from members with a connected Claude account, because those run on the sender's own claude.ai account and follow that seat's limits.